A ski resort's operations agent often has nothing to do but wait. In the morning it waits on a long snowfall calculation that the server runs. In the afternoon it waits for a manager to approve a lift closure. The developer assumed that both waits were free.

In a Claude Managed Agents (beta) session with async tools, where the agent makes calls from scripts that it writes, the session's status decides. Session runtime accrues while the session is `running`, and that covers time in which the agent only waits for a script or for a call that the server runs. The morning wait counts.

The afternoon wait is a call that waits on the client. It accrues no runtime once nothing else runs and the session is idle. If other work keeps the session `running` meanwhile, runtime still accrues.